`UrlPdfSource` points a document block at a PDF by its web address in the Claude Java SDK, so the request does not have to embed the file as base64. It is built with `.url(...)` and passed to `.source(...)` on the `DocumentBlockParam` builder. A second alternative to base64 covers documents in the Files API: the builder shortcut `.fileSource(id)` takes the file's ID.

```java
DocumentBlockParam fromUrl = DocumentBlockParam.builder()
    .source(UrlPdfSource.builder().url("https://...").build())
    .build();

DocumentBlockParam fromFile = DocumentBlockParam.builder()
    .fileSource(id)
    .build();
```